**I just want Claude Code to always treat `npm test` the same way. Someone told me I have to write a mod with a `tool.check` hook for that. True?**

No, a mod is more than you need. When the command or path is fixed, use a Claude Code permission rule such as `Bash(npm test)`, which takes no code at all.

A mod's `tool.check` hook, which handles the event where Claude Code decides whether a tool call may run, is for decisions that depend on what's true at the moment of the call. The current Git branch is one example: you might refuse `git push` only while the branch is `main`. A value that another hook recorded earlier is another. If your decision never changes, write the rule. If it has to look something up first, handle `tool.check`.